A solo developer, Tomasz, wants an agent to rebuild his team's sales summary every morning. He dreads setting up a server just to start the job on time, and then keeping that server alive.

Claude Managed Agents handles this with a scheduled deployment, announced by Anthropic in public beta on the Claude Platform. A scheduled deployment runs a Claude Managed Agent on a cron schedule, which is a recurring time pattern. Every time the schedule fires, the agent starts a new session and completes its task. There is no scheduler for Tomasz to build or host, so his part is the agent, its task and the cron schedule that decides when each new session begins.